Before her team adds a new tool, an engineering lead at a furniture retailer likes to write down which outside address it talks to. A colleague has proposed the PayPal plugin for Claude, which is listed in the Claude plugin marketplace on claude.com, and she wants the name of its connection and the host behind it.

The plugin's listing answers both questions under "What's included". It contains a connector named PayPal Sandbox, and that connector connects to this host:

```
mcp.sandbox.paypal.com
```

The plugin as a whole works through PayPal's APIs and PayPal's MCP (Model Context Protocol) server, and this is the connection its listing names. She records the connector name and the hostname in her notes. To check the link after adding the plugin, her team can run its `/setup` command, which tests the MCP server connection and shows the active environment.